**Surviving the gap between one agent session and the next**

An agent spends one session building a web app's login flow, and the next session begins with a fresh context. For the second session to continue the job, the state of the project must have been recorded somewhere that persists. Files set up on purpose, rather than written haphazardly during the work, provide that handoff, so every session starts where its predecessor stopped. On the Claude API, this recovery role belongs to the memory tool, used in its multisession software development pattern.